**feature-risk-assessment is qualitative**

The feature-risk-assessment skill, part of the product-legal plugin in Anthropic's claude-for-legal repository, analyzes what could go wrong with a feature, how likely it is, how bad it would be and what mitigates it. The analysis is qualitative, and the skill states that it doesn't do quantitative risk modeling. If the company has a formal risk framework with numbers, the skill says to use that framework.